Pasting an ID that starts with `org_` into a client's key instructions looks harmless to a developer at a brewery-inventory software company. She copied it from the organization her own team uses internally.

Both the prefix and the organization are wrong. For a customer-held key under Enterprise Frontier Safeguards (EFS), a beta feature of Claude Platform, the organization ID must come from the vendor's organization that carries its customers' traffic. The vendor's internal organization is the wrong one. The brewery's own Anthropic organization, if it has one, is wrong too.

To get the value, open the organization settings page in the Claude Console for the customer-traffic organization and copy the UUID without the `org_` prefix. That UUID replaces every `<ORGANIZATION_UUID>` in `customer-key-setup.md`.